**Reusing a key that is already taken**

An OAuth `client_id` has changed, but the MCP server keeps its address, so the new credential needs the same `mcp_server_url` as the old one. In Claude Managed Agents (beta), `client_id` cannot be updated, and adding a second active credential with that URL to the vault (the credential store) returns a 409. The old credential has to release the key first, and its secret is purged in the process. The operation that accomplishes both is archiving, and it frees a `secret_name` on an environment-variable credential in the same way.